Swapping the primary model ID may leave a second, outdated model name in code that moves from Claude Opus 5.6 to Claude Fable 5.2. Look at the model configured to take over when the primary model declines a request. If it is `claude-opus-5-5`, it needs to change as part of the migration. Choose the replacement from the list of models allowed for that role with Claude Fable 5.2, known as its permitted fallback targets.